**Q: Does a tool call count as Claude "talking"? I'm not sure which response blocks should mark a step as not silent.**

**A:** A tool call doesn't count. Anthropic's Python example for quiet agents walks through `response.content` and treats two kinds of block as speech: a `text` block with text in it, and a non-empty `thinking` block, which is a progress update when `display` is `"updates"` (beta header `thinking-display-updates-2026-08-18`). Each gets printed, the second behind an `[update]` prefix, and each sets `spoke`. A `tool_use` block leads to a tool result and leaves the flag alone.

```python
spoke = False
for block in response.content:
    match block.type:
        case "text" if block.text:
            print(block.text)
            spoke = True
        case "thinking" if block.thinking:
            print(f"[update] {block.thinking}")
            spoke = True
        case "tool_use":
            ...  # build a tool_result; spoke is unchanged
```

The `if` guards keep empty blocks from counting.